Media statistics in the Zoom Video SDK for Web arrive inside a `data` object labeled by a `type` string. A payload typed `'AUDIO_QOS_DATA'` holds `encoding`, `bitrate`, `avg_loss`, `max_loss`, `jitter`, `rtt` and `sample_rate`, and it comes from `audio-statistic-data-change`. A payload typed `'VIDEO_QOS_DATA'` holds `encoding` (true for send, false for receive), `width`, `height`, `fps`, `bitrate`, `avg_loss`, `max_loss`, `jitter` and `rtt`, and it comes from `video-statistic-data-change`. The Zoom plugin in anthropics/knowledge-work-plugins groups these under network and quality events.

```javascript
client.on('audio-statistic-data-change', (payload) => {
  console.log(payload.data.sample_rate, payload.data.rtt);
});

client.on('video-statistic-data-change', (payload) => {
  console.log(payload.data.encoding, payload.data.fps);
});
```